A head of product is writing growth goals for her team and wants one line about being "good at AI". One colleague says that means finishing faster, and another says it means getting better results. She needs a definition that the whole team can share.

Claude Academy's "AI Fluency for builders" course, made for product people, designers and makers, offers one. It defines AI Fluency as working with AI effectively, efficiently, ethically and safely. The definition has four parts, so neither speed nor results covers it alone: her colleagues have named efficiency and effectiveness, and ethics and safety sit beside them. The definition appears in the first lesson, "Welcome to AI Fluency for builders", whose 4-minute video explains what AI Fluency means in practice. She can use those four words in the goals and point the team to that lesson.